**Getting the agent's report into the Slack thread**

A report written inside a Claude Managed Agents session reaches Slack users in two steps: read it out of the session, then upload it to the thread under the same filename. The Slack data analyst bot in the Claude Cookbook repeats both steps in Python for every downloadable file in the session's listing. The read is `client.beta.files.download(f.id).read()`, and the upload is the Bolt app's `app.client.files_upload_v2`.

```python
outputs = client.beta.files.list(scope_id=session_id, betas=["managed-agents-2026-04-01"])
for f in outputs.data:
    if not f.downloadable:
        continue
    content = client.beta.files.download(f.id).read()
    app.client.files_upload_v2(
        channel=channel, thread_ts=thread_ts, filename=f.filename, content=content
    )
```